**Q: I do org administration for our Claude Console account only now and then, and use my `default` `ant` profile the rest of the time. What's the tidy way to wrap up each session?**

Start by reactivating the profile that was active before the `org:admin` sign-in, since that sign-in made `admin` the active profile. In your case:

```bash
ant profile activate default
```

That switch doesn't delete anything: the `admin` profile's credential stays on disk. Decide whether you'll need it for your next admin session. If you won't, log that profile out by name:

```bash
ant auth logout --profile admin
```

The logout revokes the profile's tokens on the server and deletes the credential. Substitute your own profile name if you signed in under something other than `admin`.